Mei organizes a conference and lists speakers in a Claude Docs table. She wants them ordered by name, but the ordering options she saw in another table are missing here. Earlier she had joined some cells vertically to group a panel.

Sorting lives in the cell menu, opened with Shift+F10 in a table cell (Fn+Shift+F10 on a Mac laptop). "Sort column ascending" and "Sort column descending" appear only when the table has at least two rows below its header row and no cells merged across rows. Mei's grouped panel breaks the second condition, so the items aren't offered. In a table that qualifies, they sort by the column the cursor is in, so the cursor belongs in the name column.

The same menu has another conditional item: "Merge cells" is there when more than one cell is selected.